**Q: Cowork says "Billing issue" and gives me nothing to click to retry. What does that mean? My company uses Claude Desktop with its own gateway.**

It means the request was refused with HTTP 402 by your inference provider or gateway. In third-party (3P) deployments, Claude Desktop v4.4212.0 (2026-10-29) changed Cowork to show "Billing issue" for that refusal, in place of the earlier message "Something went wrong". The message comes with no Try again button, so the missing button is expected and not a display fault. The refusal comes from the provider or gateway, so tell the person who manages it that you are seeing an HTTP 402.